**Chaining commands and redirecting output**

Felix, a frontend developer, wants Claude Code to run lint and then tests after each edit, appending the test output to a file. He put `&&` and `>>` into an argument list, and they reached the program as literal text.

A command hook, a command that Claude Code runs on an event, uses shell form when `args` is omitted. The `command` string goes to `sh -c` on macOS and Linux, to Git Bash on Windows, or to PowerShell when Git Bash isn't installed. The `shell` field chooses explicitly. The shell tokenizes the string, expands variables, and interprets pipes, `&&`, redirects, and globs. With `args` present no shell is involved, which explains Felix's symptom.

```json
{
  "type": "command",
  "command": "npm run lint && npm test >> test.log"
}
```

Leave `args` out whenever a hook needs shell features such as pipes or `&&`.